**Q: My understanding is that passing parity tests alone doesn't close out Step 6 of the Claude Code Migration Kit, and the old suite has to be run again too. Is that so?**

That is correct. The done-gate for Step 6 (Match behavior) has two conditions. Every test in the parity referee, the check that compares the port with the old code, must pass. In addition, the original suite must have been re-run on the original code with zero inherited failures. Both counts have to be documented in the report. A different gate applies to redesign migrations that have no inherited suite: there it is the built parity referee's scenario list, signed off by the human.